Judging whether a bond looks rich or cheap draws on spread frameworks and on measures such as G-spread, Z-spread and OAS (option-adjusted spread). That knowledge, including rich-cheap analysis, is what the `bond-relative-value` skill covers. To run a bond relative value analysis with spread decomposition and scenario stress testing on LSEG data, a user of the LSEG Financial Analytics Plugin types `/analyze-bond-rv`.